Joining a plant's scattered exports into one dataset is a job the Claude for Manufacturing plugin can do with no connector at all, because scheduled file exports are its intended input rather than a backup. The join keys are existing identifiers, namely supplier, asset, lot, sales order, production work order and part number, and any connected systems are read alongside the export folder. Users get back a single workbook plus a report of each unmatched record with a suggested action. Requests such as "Pull the data together" or "why don't these numbers match?" go to the skill responsible, `data-consolidate`.